Consultants at a strategy firm keep creating Claude projects without recording which engagement pays for them. The practice manager chases them by email and wants the code captured at the start.

Project tags in Claude Enterprise can enforce this. A tag is a reporting category like `cost_code`, and its value is the code itself. An Owner can set the tag's Projects setting to "Required," which makes users set a value on new projects.

Tagging a project doesn't need an Owner. Anyone with "Can edit" access can do it:

1. Open the project.
2. Under Tags, click "Add tag."
3. Select the tag, then pick or enter a value.

Spend only counts toward a tag from the time it's added, so projects should be tagged before work starts. Tag names and values are visible to everyone in the organization and shouldn't contain sensitive information.